"Can I just shelve this session so the half-finished script never reruns?" asks a developer at a genealogy service, whose record-merging agent was frozen by the company's administrator. On a self-hosted Claude Managed Agents server, archiving the session does block an interrupted call from repeating. It is a one-way action, however, and the session's `/workspace` can disappear at the stack's next check, which might happen immediately.

The order therefore matters: complete all the steps for stopping the sandbox, copy the files out, and only then archive. Permissions matter here too. Under the built-in roles, while a pause set by an administrator is in effect, nobody but an administrator can archive the session. This developer needs the administrator to do it.